`window.zoomSdk` is a global that the Zoom Apps SDK defines itself. Because the name is already taken, declaring `let zoomSdk` in app code causes a redeclaration error. The Zoom Mail reference in the partner-built Zoom plugin for Claude flags this as important and assigns the global to a variable with a different name:

```javascript
// IMPORTANT: Do NOT declare "let zoomSdk" - causes redeclaration error
// The SDK defines window.zoomSdk globally
let sdk = window.zoomSdk;
```